After a laptop died, an interior design studio hoped to recover a client presentation from the claude.ai chat where a designer had attached it. The studio's developer fetched the file by ID and got words without slides.

The Compliance API's Download file content endpoint, available to Claude Enterprise organizations, streams what claude.ai stored, which isn't always identical to the upload. Some documents attached to chats, for example Word files, PowerPoint files and some PDFs, are stored as the text that claude.ai extracted. For those, the endpoint returns the extracted text under the original file name, and the original document is not available through the Compliance API. Room photos have a similar caveat, since images can be served as a processed copy instead of the uploaded bytes.

The developer can hand over the presentation's text, but the deck itself must come from another place.